SEP-2596 (created 2026-04-17) gives Deprecated Model Context Protocol (MCP) features a twelve-month minimum window that spans at least two six-month release cycles. Six-month cycles were discussed at the NYC maintainer meeting of March 31, 2026. The policy assigns a purpose to each of the two: one cycle lets SDK maintainers ship migration support, and the other leaves room for downstream adoption.